Instructions kept at a repository's root in `AGENTS.md`, `CLAUDE.md`, `.claude/CLAUDE.md` or `.claude/rules/` are also picked up by the Claude agent that fixes GitHub pull requests. The copies it uses come from the default branch. Files such as these are read in addition to the dedicated steward file at `.claude/skills/steward/SKILL.md`, and the agent reading all of them is PR Steward.